An engineer on a game studio's chat moderation service is wiring it to the Claude API through SPIRE, which issues SPIFFE workload identities. The trust domain is `prod.example.com`, the public discovery endpoint is `https://oidc-discovery.prod.example.com`, and it is unclear which one names the issuer.

Anthropic's Workload Identity Federation matches the `iss` claim of a JWT-SVID, the workload's signed token, against a registered federation issuer. The claim must equal that issuer's `issuer_url`. In `discovery` mode, where Anthropic reads an OIDC discovery document over HTTPS, the value is the discovery endpoint's public URL. SPIRE fills `iss` from the `jwt_issuer` server setting:

```text
server {
    trust_domain         = "prod.example.com"
    jwt_issuer           = "https://oidc-discovery.prod.example.com"
    # ...
}
```

The engineer registers that same URL as `issuer_url`. The trust domain scopes the `sub` claim and does not need to share a hostname with the issuer URL.